A hosted programmatic environment with Claude in it lets institutional investors, asset managers, hedge funds and banks reason over a provider's market data, research and analytics, according to that provider. It said these clients more and more want AI-assisted workflows that run against select sets of its data, and that its engineers ship such capabilities faster thanks to firm-wide adoption of Claude Code. The provider is FactSet, describing its partnership with Anthropic.